**The `updated_at` on one of our roles moved. Do the Compliance API role endpoints keep a changelog of assignments and permissions?**

For history, use the Activity Feed, the Compliance API's record of events. Filter it on the role-based access control (RBAC) activity types. Two examples are `rbac_role_assigned`, for role assignments, and `rbac_role_permission_added`, for permissions added to a role. These are examples rather than the full set of RBAC types.

The present state comes from a different call: List Compliance Role Permissions returns what the role is granted at the moment you ask. A practical approach is to read the current permissions first, then query the Activity Feed for the RBAC events that show how assignments and permissions changed.